`properties` and `required` are the two keys that fill out the object schema in a custom tool's `input_schema` in Claude Managed Agents (beta `managed-agents-2026-04-01`). A custom tool is a `"type": "custom"` entry in `tools` on `POST /v1/agents`. `properties` declares each input, and `required` lists the mandatory ones. The `run_linter` tool has a single input:

```json
"input_schema": {
  "type": "object",
  "properties": {
    "file_path": { "type": "string", "description": "Path to lint" }
  },
  "required": ["file_path"]
}
```

Here `file_path` is a string and is mandatory.